Intent-grouped tools are Anthropic's recommended design for a Model Context Protocol (MCP) server. Instead of wrapping an API one-to-one, the developer groups tools around what the agent is trying to do, so a task takes a couple of calls. Anthropic says fewer, well-described tools consistently outperform exhaustive API mirrors. Its example is that this single tool:

```
create_issue_from_thread
```

beats this chain of primitives:

```
get_thread + parse_messages + create_issue + link_attachment
```